Between appointments, the owner of a hair salon has a few minutes to read her report and decide what to do next. A 40-row table with a summary underneath would leave her doing the analysis herself.

The report-builder skill in Anthropic's Small Business plugin lists that layout, which it calls leading with the table, among the failures in its gotchas file. Claude is told to open a report with the one sentence that matters, three headline metrics and three findings. Everything else goes in the workbook.

The file's reasoning is that owners ask for a report because they want a decision. A wall of numbers hands the analysis back to them, and that analysis is the job they were trying to hand off. The salon owner would therefore read the key sentence first and turn to the workbook for detail.